# An Owner's logbook: first week with Inference hooks

These illustrative entries come from an Owner at a Claude Enterprise organization who connected an AI security server, which returns allow or deny verdicts, through Inference hooks.

**Monday.** I saved the endpoint. The page started with **Mode** at **Allow the request** and a 5,000ms prompt timeout. **Check prompts and tool calls** and **Validate tool calls** were on, while **Check files** and **Send file content** were off. No member traffic reached the server, since **Enforce verdicts** was still off.

**Tuesday.** I selected **Shadow mode** so that live verdicts would block nobody, set **Requests inspected (%)** to 25, and turned on **Enforce verdicts**. The confirmation dialog box restated my failure handling choice. The change needed about a minute to reach every Anthropic server, and in-flight requests finished under the old setting.

**Wednesday.** I moved **Mode** to **Block the request**. A conversation showed some turns checked and others skipped, which is expected: each request rolls once for its whole turn. Unsampled requests and files proceed uninspected even in this mode. I raised the value to 100 to inspect everything; 0 would turn inspection off.

**Thursday.** We began trying file checks (beta) without giving up prompt and tool call blocking. The updated server answers `allow` to each file frame, the request describing an upload, and logs what it would have decided. Failed file frames now count toward the circuit breaker, and a trip would stop prompt checks too.

**Friday.** The logs looked right, so the server switched to real file verdicts. If we ever need to stop everything, turning **Enforce verdicts** off ends all checks within about a minute and keeps the configuration.